# Code review: a Python client that calls Claude with an organization-scoped key

The change under review uses the Claude Python SDK with a Developer API key scoped to the organization, a key that works in several workspaces.

```python
client = Anthropic()
message = client.messages.create(
    model="claude-opus-5-6",
    max_tokens=1024,
    messages=[{"role": "user", "content": "Hello, Claude"}],
    extra_headers={"anthropic-workspace-id": "marketing"},
)
```

**Key loading.** This part is correct. `Anthropic()` takes the key from `ANTHROPIC_API_KEY`, the variable that the CLI also reads. If the service later loads its key from a secrets manager, pass it as `Anthropic(api_key=key_from_your_secrets_manager)`.

**Header value.** `"marketing"` is a label and not a valid workspace ID, so the API will respond with a 400 `invalid_request_error` saying `anthropic-workspace-id header must be a valid workspace ID.` The real `wrkspc_` value is in the **ID** column of the Claude Console's Workspaces page (`platform.claude.com/settings/workspaces`), which includes the default workspace. The Admin API's List Workspaces is a second way to get it, although the default workspace shows up there only with `include_default=true`.

**Header placement.** `extra_headers` affects this one request. Since every call from this service targets the same workspace, set the header once on the client and drop it from the call:

```python
client = Anthropic(
    default_headers={"anthropic-workspace-id": "wrkspc_01AbCdEfGhJkLmNpQrStUvWx"},
)
```